**One thing to confirm in claude.ai before approving a workspace rollout**

A reviewer sees a Terraform plan that turns Claude on in a Slack workspace connected last week. The question to ask is whether anyone has saved a monthly limit in claude.ai, because Claude Tag carries none of its own before that. The setting to check is the Claude Tag spend limit, and the check belongs ahead of turning Claude on. Terraform makes the change through the beta Claude Tag API, which only Claude Enterprise organizations can use.